**Static API keys compared with Workload Identity Federation**

The Claude Platform supports static API keys and also Workload Identity Federation (WIF), which became generally available on June 17, 2026. The table sets a shared static key beside WIF.

| Question | Shared static API key | Workload Identity Federation |
|---|---|---|
| What is the credential? | A static key | A short-lived, scoped credential issued at request time |
| Is there a static Anthropic credential to create, rotate or leak? | Yes, the key itself | No |
| Whose identity is it? | Shared among the workloads that use the key | Each workload can have its own, through a service account |

Service accounts arrived on the Claude Platform together with the general availability of WIF. A service account gives a workload an identity, a set of roles and an audit trail of its own, in place of a key shared with other workloads. Under WIF, each exchange and each request is logged against that service account in the organization's audit logs.

The two approaches are not mutually exclusive. API keys keep working alongside WIF, which allows an organization to move its workloads over one at a time, and setup guides exist for each identity provider.

Interactive sessions have their own alternative to static keys, the `ant auth login` command. Anthropic's claim is that a developer who uses `ant auth login` for interactive sessions and WIF for workloads never has to handle a static API key when building with the Claude Platform.